A marketing student was compiling a table of referral campaigns by technology companies and needed the size of the prize pool for the one that Anthropic ran for Claude.ai users in spring 2025.

That campaign was the Claude 4 Invite Sweepstakes, open for entries from May 22, 2025 at 9am ET through June 4, 2025 at 9am ET. Its Official Rules stated a total prize value of approximately $40,000. Each prize was a four-month subscription to the Claude Max 5x Plan, valued at approximately $400, and the rules provided for 5 winners a day over 10 days. Multiplying those 50 prizes by $400 gives about $20,000, which differs from the stated total, and the rules did not explain the gap. In her table, $40,000 belongs as the approximate total that the Official Rules stated.